`avg_tools_per_message` is the result of a Python SDK pattern that measures parallel tool use on the Claude API. It operates on the Message objects that `client.messages.create` returned during a run.

```python
messages = []  # Message objects collected across the run

tool_call_messages = [
    msg for msg in messages if any(block.type == "tool_use" for block in msg.content)
]
total_tool_calls = sum(
    len([block for block in msg.content if block.type == "tool_use"])
    for msg in tool_call_messages
)
avg_tools_per_message = (
    total_tool_calls / len(tool_call_messages) if tool_call_messages else 0.0
)
print(f"Average tools per message: {avg_tools_per_message}")
```

The value falls back to 0.0 when no message contains a tool call, and it should exceed 1.0 when parallel calls work.